An IT lead at a regional bank is rolling out Claude inside Office for her analysts. Her team already runs its AI workloads on its own cloud account, and she asks whether the add-in can send its requests there rather than to Anthropic.

It can, and the tool for it is the claude-for-msft-365-install plugin, titled "Claude for Office — Direct Cloud Setup", in Anthropic's GitHub repository anthropics/financial-services. The plugin is admin tooling. It configures the Claude Office add-in to call an organization's own cloud instead of Anthropic's API. Three kinds of destination are named: Vertex AI, Bedrock, or an LLM gateway. After installing the plugin, she starts the configuration inside the session with `/claude-for-msft-365-install:setup`.